**Q: What would everyday data requests look like with the Microsoft Dataverse plugin? I'd like real wording, not categories.**

The listing for the Microsoft Dataverse plugin on claude.com gives example prompts, and three of them deal with data. For querying records, there is "Show me my open deals over $100K closing this quarter". For loading data from a file, the example is "Import this CSV into the contacts table". For removing many records at once, the listing offers "Bulk delete activities older than 2024". Each is a plain-English instruction that you give to your coding agent after it has been connected to Dataverse.